Engineers at a video-streaming startup work against a self-hosted Claude Managed Agents server from their shells. They have been copying tokens out of a browser by hand and want to sign in from the command line instead.

The server's terminal login feature fits. It uses the application whose client ID is given in `login_client_id`, a field of an `auth.issuers` entry, which describes one OpenID Connect issuer that the server trusts. Only one issuer can set this field, so a team with several providers has to pick one.

```yaml
auth:
  issuers:
    - name: startup
      issuer_url: https://login.example.com
      audiences: [streaming-agents]
      login_client_id: terminal-app-client-id
      login_scopes: [openid]
      roles:
        - group: engineers
          role: developer
```

`login_scopes` lists the scopes that the login requests. The value shown, `[openid]`, is its default. The field depends on `login_client_id` and needs it to be set.